**Q: I'm new to the math-proof plugin and opened the ledger from a siege run. Some lines have words in square brackets. What do those mean?**

The plan brief of the siege skill (`/math-proof:siege`) gives the judge two tags for the claims ledger. `[GOAL]` marks the line stating the headline goal and goes right after the status word:

```
PROVED: [GOAL] …
OPEN: [GOAL] …
```

`[AUDIT]` goes on a PROVED line recording that a separate verify query, a question sent to another worker to check the text, examined a complete written proof chain. An `[AUDIT]` line names that query's locator (its result file stem, such as `round2_q3`) and cites by number the `[GOAL]` entry it certifies, written as "entry N" or "#N".